A competitor-pricing tracker requests JSON output and lets the model use a server tool. After a refusal, its code retries with the token from the response and sometimes receives a 400 error. The developer is about to add "try again without it" everywhere.

That shortcut can cost money. Under server-side fallback on the Claude API (beta, header `server-side-fallback-2026-07-01`), when the requested model or a fallback model is later than Claude 5.5, a refusal that follows schema-mismatched output can arrive with no further attempt.

If the mismatched output was a tool call, the refusal carries no fallback credit token at all. If it was JSON output, redeeming the token can return a 400. The next step then depends on server tools. When none ran, resend the request without the token. When one ran, return the error to the caller, because a retry runs and bills the tool again.